**My screenshots fit the model's size limit. Can they become too big later in the same session?**

They can, once a request holds many images. The Claude API applies a stricter limit on each image's width and height to any request containing more than 20 images, and a computer use loop reaches that count quickly.

Captures of 1920x1080 or smaller fit the stricter limit, so they need no extra handling. For larger ones, resize each screenshot before it is first sent. If you prune (remove older screenshots from the history), another option is to do so often enough that a request never carries more than 20 images. Pruning is discouraged on models with preserved thinking, where it invalidates later thinking blocks.